**Installing from a fork whose catalog has the same name**

Ingrid, a DevOps engineer, wants to try an add-on from her fork of the company's Claude Code catalog. She points the install at the fork, and nothing gets installed.

The catalog is a marketplace, and she named the fork with `--marketplace <source>` on the plugin install command, which works in a session or from the shell. Claude Code answered:

```text
Marketplace "acme-tools" is already added from a different source (github:acme/plugins). To use this source instead, remove that marketplace first with /plugin marketplace remove acme-tools.
```

The catalog that Claude Code fetched from her fork has the same name as a marketplace she had already added from a different source. In that case Claude Code keeps the existing marketplace instead of replacing it, and the plugin isn't installed. Ingrid has to choose which of the two sources she wants.